**Q: A colleague told me Microsoft Foundry supports background compaction on Claude Fable 5.2. Ours is the Azure-hosted kind. Does that apply to us?**

Your colleague is describing Microsoft Foundry (hosted on Anthropic), which has the longer list. On Microsoft Foundry (hosted on Azure), background compaction covers just seven models: Claude Opus 5.5, Opus 5, Opus 4.8, Sonnet 5.6, Sonnet 5.5, Sonnet 5, and Haiku 5.5. No Fable or Mythos model appears among them, and neither does Claude Opus 5.6. The feature, which produces a conversation summary while the chat continues on its full history, is in beta on both Foundry variants, runs through the Messages API, and requires the `compact-2026-09-04` beta.